Ten seconds feels too long to wait on a token renewal, so the engineer behind a ski-resort trail-report generator plans to drop the wait to three and leave everything else alone.

That change breaks a safeguard in Anthropic's Python refresh sample for Linked billing (Claude Platform OAuth, in beta). The sample has three timing settings for the request:

```python
REQUEST_TIMEOUT = httpx2.Timeout(10, connect=2)
SECOND_REQUEST_DEADLINE_SECONDS = 4  # keep this under the 10-second read timeout
```

It allows 2 seconds to reach `auth.claude.com`, 10 seconds for an answer, and sends a second request only within 4 seconds of the first. A refresh that hits a read timeout might still be running and must not be resent. Because 4 is below 10, a timed-out request has always missed the deadline, and the connection goes on hold. With a three-second read timeout, the timeout would fall inside the 4-second window and trigger a resend.